**Step 2: stress-test the rules**

Step 2 of Anthropic's process for code migrations with Claude Code is a mini-migration that serves as a "shakedown cruise" for the larger one. For Bun's Zig-to-Rust port, Jarred Sumner used three agents. One translated three files using the rulebook, the set of translation rules from step 1. Another translated three files "like a senior Rust engineer." The third used the diff to create new translation rules. At this stage Sumner caught two critical issues that would have created numerous problems if fanned out across all 1,448 files.